**Pull request description: tune the dependency-upgrade bot for Claude Opus 5**

*Context.* The bot is built on the Claude Agent SDK and posts comments that developers read. It sends no system prompt today.

*Change 1: add a system prompt with delegation guidance.* On Claude Opus 5, Claude Code supplies a delegation instruction only through the `claude_code` system prompt preset. An omitted or custom prompt gets none, so we add our own rule for subagents, the extra agents that the model can launch:

```text
Delegate to a subagent only for large tasks that are genuinely independent and parallelizable, such as a wide multi-file investigation. Do not delegate work you can finish yourself in a handful of tool calls, and do not use subagents to verify or double-check your own work. If one subagent can complete the task, use one rather than several, and keep spawn counts low.
```

*Change 2: add hard limits.* We set `CLAUDE_CODE_MAX_SUBAGENT_SPAWN_DEPTH` and `CLAUDE_CODE_MAX_CONCURRENT_SUBAGENTS` in the environment, plus the SDK's `max_budget_usd` option (`maxBudgetUsd` in TypeScript). Claude Code and the pinned SDK are bumped in the same commit, since older Claude Code versions do not have these caps.

*Change 3: drop "re-verify before responding" from the task template.* Claude Opus 5 finds and fixes its own errors well unprompted. The line compounds with that behavior, so it costs more and improves nothing.

*Change 4: quiet the correction commentary.* Claude Opus 5 narrates corrections more than prior models. The new prompt permits a correction only when the error would change the user's code, conclusions or decisions, asks for it to be plain and brief, and ends: "For slips that change nothing for the user, make the fix and move on without noting it."